**Removing, promoting and holding participants in Client View**

A host who needs to remove someone from a meeting embedded with the Zoom Meeting SDK for Web's full-page Client View calls `ZoomMtg.expel({ userId })`. Handing over the host role uses `ZoomMtg.makeHost({ userId })`, naming a co-host uses `ZoomMtg.makeCoHost`, and placing a participant on hold uses `ZoomMtg.putOnHold` with `bHold: true`. The zoom-meeting-sdk-web skill groups these four as host controls, and its examples of the last two pass `oderId`. Exiting takes an empty object: leaving is `ZoomMtg.leaveMeeting({})`, and ending the meeting is `ZoomMtg.endMeeting({})`.

```javascript
ZoomMtg.makeCoHost({ oderId });
ZoomMtg.putOnHold({ oderId, bHold: true });
```